**`list_docs`: a direct resource in the MCP Python SDK**

`list_docs` is an example of a direct resource, meaning a Model Context Protocol (MCP) resource with a static URI and no parameters. Written with the MCP Python SDK, it is registered at `docs://documents`, takes no arguments, and returns the keys of `docs`, which maps document IDs to their text. Its `mime_type` of `application/json` hints to the client that the list comes as JSON.

```python
@mcp.resource(
    "docs://documents",
    mime_type="application/json"
)
def list_docs() -> list[str]:
    return list(docs.keys())
```